**"Is 6.5 a good score?"**

Rashid, a product manager, receives the first result from his engineer's new evaluation of a code-generating Claude API prompt: 6.5. He asks whether that counts as passing. Until now, the team judged prompt edits by reading a few outputs and debating which felt better.

With code-based grading, which scores generated code for format and valid syntax and is combined with a model grader's score for task following, the first run after implementation produces a baseline score. That number isn't inherently good or bad. What matters is whether refining the prompt can improve it. The engineer changes the prompt, for example by adding "Do not add any comments or commentary or explanation," reruns the evaluation, and compares the new score with 6.5. The comparison gives Rashid a quantitative measure of prompt engineering progress in place of the team's subjective assessment.